**Q: I came across something called Caffeine in the Claude marketplace. What is it?**

Caffeine is a connector for Claude, listed at claude.com/marketplace/plugins/caffeine. Its tagline is "Describe an app and Caffeine builds, deploys, and hosts it — no servers, no setup." The listing has an "Add to Claude" button and presents Caffeine as an AI app builder. You explain the software you want in ordinary language, and the finished app is deployed onto the Internet Computer (ICP), which the listing calls a sovereign, serverless cloud. Using the connector requires a caffeine.ai account.